The `k12-lesson-differentiation` skill (anthropics/k12-teacher-skills) tells Claude to begin a later revision by changing `differentiation.json`, the lesson's content file. In a Claude Doc, Claude edits just the affected part. If part of the Doc reads differently from what Claude wrote, a person changed it, and Claude leaves it alone unless it is the part it was asked to change. On the Design canvas, Claude reads each affected artboard (one printed page), keeps the teacher's edits, changes only what was asked, and never recreates the canvas.